Two jobs share one Claude API workspace at a music-streaming company: a playlist-title generator and an older tagging pipeline. The organization has Legacy ZDR, meaning a zero data retention arrangement other than Enterprise Frontier Safeguards ZDR, and it has learned that the arrangement doesn't cover Claude Opus 5.6. The playlist team still wants the model.

There is a route. The organization can enable 30-day retention for a workspace and call `claude-opus-5-6` from that workspace, which meets the model's retention requirement.

Flipping the setting on the shared workspace would affect both jobs, since it applies to the whole workspace. If the tagging pipeline is to remain under Legacy ZDR, it has to run in another workspace, on a model that doesn't require retention. The developer separates the two jobs and enables 30-day retention only where the playlist generator runs.